The platform team at Yuki's company runs a homegrown linting bot that comments on every pull request. Claude has been handling her human reviewers' remarks, but the bot's complaints sit untouched, so she has been pasting them into the chat one at a time.

During a Claude Code watch, the ongoing work on a pull request that follows `/ship`'s review or starts with `/steward`, Claude works on comments from you and from some reviewers by default. Yuki can add a review bot to that group. At the Claude Code prompt, she types `/steward +` followed by the bot's name:

```text
/steward +my-lint-bot
```

She should add only a bot that she trusts, given that Claude works with her sign-ins during a watch. If the watch ends and she restarts it with `/steward`, she names the bot again.